# Questions a new integrator asks about remote session messages

**Which Compliance API call returns a cloud session's conversation?**
`GET /v1/compliance/apps/sessions/remote/{session_id}/messages`. Remote sessions run in Anthropic-managed cloud environments, and the family also covers Claude Tag sessions on a self-hosted runner pool and sessions in the new projects experience. Coverage of some products is in beta.

```bash
curl --fail-with-body -sS \
  "https://api.anthropic.com/v1/compliance/apps/sessions/remote/cse_01WpQrStUvXyZaBcDeFgHjK6/messages" \
  -H "x-api-key: $ANTHROPIC_COMPLIANCE_ACCESS_KEY" \
  -H "anthropic-version: 2026-10-21"
```

**Will my Admin API key work?**
No. It receives 403 Forbidden. The call needs a Compliance Access Key that has the `read:compliance_user_data` scope, and only Claude Enterprise organizations can use it.

**What comes back?**
Three top-level fields. `data` is a paginated array of messages, `next_page` leads to the following page, and `session` is an envelope describing the session itself with `id`, `organization_uuid`, `user`, `agent_id`, `started_by_user`, `status`, `created_at`, `updated_at`, `product_surface`, `claude_project_id`, `scheduled_task_id` and `tags`.

**Is that everything Claude saw and did?**
No. You get user prompts, assistant responses, and tool calls with their results. Images and thinking blocks are omitted, some messages that Claude received are absent, and a message with the `user` role may not have come from a person.

**Why does a valid-looking session ID return 404 Not Found?**
The session may still be `pending`, it may have been deleted or never have existed, or it may belong to an organization that your key cannot read.